One step of a cloud backup provider's Monday access sync never works: the step that hands the incident-response toolset to a Slack channel. The other toolsets attach normally through the same script.

That toolset is the Bundle of an on-call setup. In Claude Tag, a Bundle is a named set of access, such as connectors, repositories and credentials, that Claude can use in the Slack channels or workspaces where it is attached. The Claude Tag API, in beta and available only to Claude Enterprise organizations, can neither attach nor detach the Bundle of an on-call setup.

The restriction has a second half. Where the on-call setup manages a channel or workspace, the API can't change attachments in that place at all. The sync script should therefore skip two things: the on-call Bundle, whatever the destination, and every attachment change in the channels or workspaces that the setup manages.